**Why a Claude policy for nonprofits keeps its prohibitions few**

Staff who meet a long run of restrictions take it as a warning and quit bringing use cases forward for discussion. To prevent that, a nonprofit writing rules for its Claude Team or Enterprise account leads with what it wants people to use Claude for and limits the hard lines to a short list. Replies to the pre-drafting staff check-in supply the material. In Claude Academy's template this is the AI use policy's second section, covering encouraged, ask-first and not-permitted uses.